**Reusable patterns, filled in during the chat**

In the email-agent demo for the Claude Agent SDK, the reusable logic of a one-click Action is kept apart from the exact values it runs with. The logic sits in handler functions that belong to templates, each describing a pattern specific to the user. The values arrive mid-conversation, when the chat agent creates an instance of a template with precise parameters. This combination is called the hybrid template + instantiation model.